**How many stages are in Anthropic's method for getting an agent to production?**

The methodology built by Anthropic's forward deployed engineering (FDE) team has five phases, which together contain 13 steps. The phases are:

- Phase 1: Prioritize the use case
- Phase 2: Discover and design
- Phase 3: Build, evaluate, and prove it in production
- Phase 4: Go live
- Phase 5: Sustain

The team presents the steps as a build loop that a use case moves through and then exits to Sustain. Each new use case starts again at Step 1, and it does so on the same platform.